**Decision guide: how do I control where Claude inference runs on my platform?**

The mechanism for choosing the location of model inference depends on the platform through which you reach Claude. Find yours below. The `inference_geo` request parameter mentioned here takes `"global"` or `"us"` and requires a Claude 4.6 or later model.

**Claude API (first-party).** Send `inference_geo` with the Messages API request.

**Claude Platform on AWS.** The `inference_geo` parameter is available. Workspace geo, the separate setting for where data is stored at rest and where endpoint processing occurs, cannot be configured here. Claude Managed Agents sessions on this platform run with workspace geo `"us"`.

**Claude Models on Google Cloud (Anthropic managed).** The parameter is available, and it is the only way to get US-only inference. Each workspace permits all inference geos and has `"global"` as its default, and the Claude Console displays both settings as read-only. Workspace geo is fixed as well. Put `inference_geo: "us"` on every request that should stay in the US.

**Claude Models on Google Cloud (Google managed) and Amazon Bedrock.** The parameter does not apply. The endpoint URL or inference profile decides the inference region.

**Claude in Microsoft Foundry.** The parameter does not apply here either. A deployment hosted on Azure can use the US Data Zone Standard deployment type, which keeps inference inside the United States.

**OpenAI SDK compatibility endpoint.** `inference_geo` is unavailable through this endpoint.

Two pairs of names are easy to confuse. Claude Platform on AWS supports the parameter while Amazon Bedrock does not, and on Google Cloud the Anthropic-managed offering supports it while the Google-managed one does not.